# The Size and Shape of an Initiating-Coverage Report

Anthropic's GitHub repository anthropics/financial-services contains an equity-research plugin, and one of its skills is initiating-coverage. The skill's fifth and final step, Task 5 (Report Assembly), writes a DOCX equity research report from the research, financial model, valuation and charts that Tasks 1 through 4 produce.

Task 5 fixes the dimensions of the finished document. It runs 30-50 pages, with 30 as the minimum, and holds 10,000-15,000 words, with 10,000 as the minimum. Embedded in the text are 25-35 charts as PNG or JPG images and 12-20 financial tables. Density, meaning how much of each page is filled, is set at 60-80% coverage.

The first thirty pages fall into four blocks. Page 1 is the Investment Summary. Pages 2-5 hold Investment Thesis & Risks. Pages 6-17 are "Company 101," the background on the business and its market. Pages 18-30 carry the Financial Analysis.

Task 5 calls the shortest of these blocks, page 1, "the most important page." That single page must open with an "INITIATING COVERAGE" header, and the label "Company Update" is ruled out. It also needs a thesis-focused title, a rating box, research analyst information with credentials, a stock price performance chart numbered Figure 1, 3-4 investment bullets and a financial summary table.

The repository's README states that its agents draft analyst work product for review by a qualified professional and do not make investment recommendations.